**Ruby: how do I reference the Claude model, and what's the client called?**

*I'm adding a feature to an existing Bundler project and would like a working snippet.*

Run `bundle add anthropic` to install the Anthropic Ruby SDK, published as the `anthropic` gem. The client is `Anthropic::Client`, and the constant `Anthropic::Model::CLAUDE_OPUS_5_6` names Claude Opus 5.6. Pass `model`, `max_tokens` and `messages` as keyword arguments to `client.messages.create`; each message is a hash with `role` and `content` keys.

```ruby
require "anthropic"

client = Anthropic::Client.new
message = client.messages.create(
  model: Anthropic::Model::CLAUDE_OPUS_5_6,
  max_tokens: 1024,
  messages: [{ role: "user", content: "Give me a fun fact about octopuses" }]
)
puts(message.content)
```

Calling `message.content` on the result gives you the reply.